**Q: The open questions at the bottom of our specs tend to sit there forever. Does the way I word my Claude Cowork prompt make any difference to that?**

It does, if you say who the questions are for. When you ask Claude Cowork for a PRD (product requirements document), write "flag every open question for design review" rather than only asking for a list of open questions. The words "for design review" give each unresolved item a clear next owner, which keeps it from sitting in a list nobody picks up. Before you send the PRD on, confirm that every flagged question is one you actually left open when Cowork interviewed you about the problem.